**What exactly does `environments.processWork` allow? I spotted it in the Claude User role for Claude Models on Google Cloud (Anthropic managed) and can't tell from the name.**

It's the Google Cloud IAM permission for the work-item actions of a self-hosted sandbox worker. Five routes depend on it:

```
GET  /v1/environments/{environment_id}/work/poll
POST /v1/environments/{environment_id}/work/{work_id}
POST /v1/environments/{environment_id}/work/{work_id}/ack
POST /v1/environments/{environment_id}/work/{work_id}/heartbeat
POST /v1/environments/{environment_id}/work/{work_id}/stop
```

From top to bottom, the worker polls for work, updates a work item, acknowledges it, sends heartbeats for it and stops it. `roles/claude.user` and `roles/claude.admin` include the permission, and `roles/claude.viewer` doesn't. Don't confuse it with `environments.update`, a separate permission that authorizes only `POST /v1/environments/{environment_id}`. Running a session also takes further permissions, such as `sessions.get` and `sessions.update`.